After a successful test on one snippet, a backend developer at a logistics company faces several repositories and a plain vector store that embeds text exactly as it arrives. He is about to write a separate script to add a description to every piece first.

The Claude Cookbook guide "Enhancing RAG with Contextual Retrieval" (September 13, 2024) already has a Python class for this step. `ContextualVectorDB` extends the guide's basic `VectorDB` with automatic contextualization during ingestion, meaning that Claude writes a short situating description for each chunk as the data is loaded. This scales per-chunk context generation up to an entire dataset. He creates an instance with a `name` and calls `load_data(dataset)`. That method asks Claude for each chunk's context, embeds context and chunk together with Voyage AI, and saves the result. The contextualization cost falls once, at ingestion, and not on each query.